**Q: Is there a separate stream to subscribe to for each workflow run? And if my listener was offline, are those events gone?** First week with Managed Agents, so go easy.

**A:** You follow runs on the stream you already have. In Claude Managed Agents (beta), the `workflow_run.*` events that describe a workflow run arrive on the session's event stream, which is the primary thread's stream. They also come back when you list the session's events, so a client that missed the live stream can list events to catch up on what its runs did. One thing won't work as a fallback: run events don't trigger webhooks, so a webhook endpoint won't receive them.